**Q: I've been through Claude's settings looking for a place to change my VAT ID and haven't spotted it. Where is it?**

It's inside the form for updating your payment details. On a paid Claude account, open Settings > Billing and click the "Update" button next to your payment method. The payment update form that opens should include a field for entering or changing your Tax or VAT ID. To reach Settings, click your initials or name in the lower left corner after logging in. Edit the ID and save. The change covers future billing cycles only, as completed invoices cannot be updated retroactively.